A warehouse system generates a stock report each morning as a PHP string. The developer wants Claude to have it for a day only, and wants to print the exact end time in the job's log.

One Claude Files API upload handles both wishes. In the Anthropic PHP SDK (0.43.0 or later, through `$client->files` with no beta header), `FileParam::fromString()` wraps the in-memory report and `expiresInSeconds: 86400` makes it expire 24 hours after upload. The returned object exposes the end time as `expiresAt`.

```php
use Anthropic\Core\FileParam;

$temporary = $client->files->upload(
    file: FileParam::fromString($content, 'report.txt', contentType: 'text/plain'),
    expiresInSeconds: 86400,
);
echo $temporary->expiresAt?->format(DATE_ATOM), "\n";
```

`format(DATE_ATOM)` renders the timestamp for the log line. The nullsafe `?->` operator is there because `expiresAt` is `null` for a file that has no expiry.